Error-report redaction in the Claude Science desktop app happened on the member's computer, before anything was sent. The app removed error messages and blanked code locations outside Claude Science's own code. Reports contained no conversation content, research data, file contents or file paths, and no usernames, account identifiers or organization identifiers. The standalone app has closed, and Claude Science is now in Claude.